An orchestra's IT developer fears that if go-live of Claude screening goes badly, backing out will wipe the endpoint, headers and timeouts she entered.

It won't. In Inference hooks for Claude Enterprise, **Enforce verdicts** is the main control that gates Claude on the AI security server's allow or deny answer. Turning it off stops all checks and keeps the configuration. Turning it on brings up a confirmation dialog box that restates the failure handling choice. Either change needs about a minute to reach every Anthropic server, and requests already in flight complete under the old setting, so neither direction is instant. For a gentler start, she can set **Mode** to **Shadow mode** before enforcing: her server then returns verdicts on live traffic and nobody is blocked.